Leaving Outlook out of a Claude Office add-in rollout that covers Excel and PowerPoint takes no editing at all. Excluding PowerPoint is different, because its `<Host>` elements have to be deleted from `manifest.xml`, but there is no Outlook entry to remove in that way. The claude-for-msft-365-install plugin generates one file per host, so skipping Outlook only means never producing its own manifest, `manifest-outlook.xml`.